Imagine a team that adjusts `allowed_hosts` every week and later asks which host list was active for one particular Claude Managed Agents (beta) session. Answering that question depends on a change log the team kept for itself. The reason is that environments, which hold the sandbox configuration for sessions, are not versioned. Anyone who edits an environment frequently should track the edits independently.